How many container builds belong in the release checklist? A landscaping firm's garden-design agent runs on Kubernetes with controlled outbound traffic, a container tailored with extra tools, and plans that get copied in and out of it.

Each of those is a customization of self-hosted Claude Managed Agents that adds a build-and-push step to every upgrade, so the count is three. The egress gateway's image must carry the same tag as the new release's other images. The firm's own sandbox image gets rebuilt after its Dockerfile is compared with `kubernetes/sandbox/Dockerfile` in the new archive; left outdated, it can cause sessions to lack features or fail to start. The Files API, used for copying files in and out of sandboxes, needs the `cma-filesync` image built from the new archive, and sandbox pods can't start without it.